# What Terraform reports about an Anthropic telemetry destination

The `anthropic_telemetry_destination` resource of the Anthropic Terraform provider describes an OpenTelemetry destination: an OTLP/HTTP endpoint that receives spans from an organization's workspaces. Alongside the arguments you configure, the resource has six read-only attributes: `id`, `created_at`, `updated_at`, `header_names`, `state` and `delivery_health`.

The `id` is the destination's unique identifier and takes the form `tdst_...`. The `header_names` list holds only the names of the registered request headers. Header values are write-only, so they are never returned.

The two timestamps differ in what moves them. `created_at` records when the destination was created. `updated_at` records the last change to its configuration or state. Changes to `delivery_health` leave `updated_at` alone, and so does adding or removing a single workspace on the destination's list. An update that changes the list does move it. Any update that sets a header value moves it too, even if the value matches the previous one.

The `state` attribute shows whether the destination receives deliveries, and Terraform does not change it. After the API disables a destination, you enable it again through the Console or the API. Running `terraform apply -replace` also produces an enabled destination, but the old one is deleted first, so export stops if the API refuses the new one.

Inside `delivery_health`, the `traces` block reports the most recent results of span deliveries in three fields. `last_error` and `last_error_at` stay null until a delivery first fails, and `last_success_at` stays null until a delivery first succeeds.